Every published version of a Claude skill is lost in two Terraform operations: a destroy and a replacement. Either one deletes the skill and all of its versions. A replacement can follow from changing the skill's `display_name`, or from changing the `name` in `SKILL.md` together with its directory. The warning applies to skills managed through the `anthropic_skill` resource of the Anthropic Terraform provider.